Under context awareness, the reported token budget equals the context window available to the request. That is 200k tokens on Claude Sonnet 4.5 and 200k tokens on Claude Haiku 4.5, the only models that have this automatic Claude API feature for tracking remaining context. Image tokens are part of the count, so images in the conversation are included in these budgets. Claude Sonnet 4.5 has been retired on Anthropic-operated platforms, and partner-operated platforms set separate schedules.